Key expiration for a Claude Developer API key is set when the key is created on the API keys page of the Claude Console (`platform.claude.com/keys/api-keys`), and it can't be edited later. You can pick a preset of 3 hours, 1 day, 7 days, or 30 days, or enter a custom date and time. The remaining option, **Never**, is intended for keys that you store in a secrets manager and rotate yourself.